# Questions and Answers: What the Zoom RTMS Server Sends

These answers use RTMS_MESSAGE_TYPE, the enum of messages between a Zoom RTMS client and server, as listed in the RTMS skill of the partner-built Zoom plugin for Claude.

**Which side sends the heartbeat ping?**
The server does. KEEP_ALIVE_REQ (12) travels from server to client, and the client's pong, KEEP_ALIVE_RESP (13), travels back.

**How does a client learn that state has changed?**
A change in stream state is reported by STREAM_STATE_UPDATE (8), and a change in session state by SESSION_STATE_UPDATE (9). Both come from the server.

**Can the client ask for state itself?**
Yes. SESSION_STATE_REQ (10) draws SESSION_STATE_RESP (11), and STREAM_STATE_REQ (19) draws STREAM_STATE_RESP (20). The update messages are adjacent in the numbering, but the two request pairs are not.

**Which message types hold the media?**
Five consecutive values do. Audio is MEDIA_DATA_AUDIO (14), video is MEDIA_DATA_VIDEO (15), screen share is MEDIA_DATA_SHARE (16), transcript is MEDIA_DATA_TRANSCRIPT (17) and chat is MEDIA_DATA_CHAT (18).

**Is there a metadata message for every media type?**
Five values are defined, all server to client, and they follow the same order as the media messages. META_DATA_AUDIO (23) carries audio metadata. The other four are listed as reserved: META_DATA_VIDEO (24), META_DATA_SHARE (25), META_DATA_TRANSCRIPT (26) and META_DATA_CHAT (27).